Chapter two was supposed to pick up where chapter one stopped. A bedtime-story app sent both to Claude in the same bulk submission, and the second came back with an unrelated hero. The developer had also planned to treat the job's output as a permanent story archive.

Neither plan matches the privacy design of the Message Batches API, which processes Messages requests asynchronously. Each request in a batch is handled independently, with no data leakage between requests, so chapter two's request had nothing from chapter one. Any shared context, such as the character list, must be included in every request that needs it.

Results are also temporary. They are available for a limited time, 29 days after the batch is created, and follow Anthropic's data retention policy. The app needs to download the stories within that period and store them itself.